**Q: I figured everything about our EFS review would come by email, so I haven't logged back in. Mistake?**

Possibly. Anthropic does email you the decision on an Enterprise Frontier Safeguards (EFS, in beta) application made from a vendor's link. During the review, though, the application's page in the Verification Portal is where two other things appear: when to expect that decision, and anything you need to answer or try again. If Anthropic is waiting on an answer from you, that page shows it.

Sign in and check it while the application is under review, which can take several weeks. After the decision email arrives, the status on the same page determines your next step.